**Q: My provisioning tool submits several URLs when it registers an issuer for Workload Identity Federation. If the Claude API rejects one, how do I know which?**

Read the start of the error message. A URL validation failure returns HTTP `400` with the error type `invalid_request_error`, and the message is prefixed with the name of the field at fault. An issuer URL with the wrong scheme, for instance, produces:

```text
issuer_url: url must use https scheme
```

The validated fields are `issuer_url`, `jwks.discovery_base` and `jwks.url`, so your tool can use the prefix to point the operator at the right input. Then check that value against the rules for URLs that Anthropic connects to: `https`, port `443`, and a public DNS hostname resolving to public IP addresses, with no IP literals.